**What kind of task really calls for an agent?**

*When is it justified to let Claude choose its own steps?*

Only when the task is open-ended. That means the number of steps is hard or impossible to predict, you can't write them down beforehand, and Claude has to select each next step using the tools you provide.

Consider a customer who reports that a parcel never arrived. Claude starts with the order history and discovers that the parcel was sent to an old address. Because of that finding, it reads your policy articles on wrong addresses. It then updates the ticket or issues a refund, with a person approving each refund. If you can list the steps in advance, use a workflow, where your code sets the order.